# How to build an activity log for a Managed Agents session

The List Events endpoint of the Claude API's Managed Agents beta accepts a `types[]` filter, which lets a log show milestones without every message.

**1. Request the event types that you want.** Results are sorted by `processed_at`, oldest first by default.

```
GET /v1/sessions/{session_id}/events?types[]=session.status_running&types[]=session.status_idle&types[]=session.status_rescheduled&types[]=session.status_terminated&types[]=session.thread_created&types[]=span.outcome_evaluation_start&types[]=session.error
```

**2. Label the status events.** Use "agent working" for `session.status_running` and "paused for user input" for `session.status_idle`. `session.status_rescheduled` marks a session that is recovering from an error state and rescheduled for execution. Word `session.status_terminated` neutrally, since termination follows either an error or completion. All four supply `id` and `processed_at`.

**3. Record child threads.** `session.thread_created` appears when a child thread is created, and it is written to the parent thread's output stream so that clients observing the session see it. Log `agent_name`, the callable agent that the thread runs, and `session_thread_id`, the new thread's public `sthr_` ID. `workflow_run_id` identifies the workflow run that created the thread and is `null` for any other thread.

**4. Number evaluations correctly.** `span.outcome_evaluation_start` marks the beginning of an outcome evaluation cycle for the `outc_` ID in `outcome_id`. Its `iteration` is 0-indexed: 0 is the first evaluation, and 1 is the re-evaluation after the first revision.

**5. Describe skipped media accurately.** A `session.error` of type `media_rejected_error` reports that the agent continued without an image or document after a model request was rejected for a cause with no dedicated error type. Do not label the item as corrupt, because it may be fine. Store `event_id`, `content_index`, `message` and `retry_status`.